A single turn can end up with more web fetches than the configured cap if it was continued using a resumption token. In that situation the Claude API enforces the web fetch tool's `max_uses` value request by request, and the turn's total is not held to that number. Resumption tokens belong to Resumable Messages, which are in beta.